Priya manages a veterinary clinic and has two accounts on the same ordering site, one for the clinic and one of her own. Her question is how she would know which account Claude is asking for during a browser task, and whether she could change it.

With the 1Password integration for Claude, in beta as of July 16, 2026, she gets to decide at each login that Claude reaches. At that point 1Password shows which item, meaning which stored login, Claude requested. Priya then has three choices, made with biometrics: approve the item, swap it for another, or deny the request. If Claude asked for her personal account, she could swap in the clinic's login. If she didn't want Claude to sign in at all, she could deny it.